A site reliability engineer at a game studio keeps a terminal open on each machine that runs Claude Code cloud sessions, watching for one that has gone quiet. He wants Prometheus to notice the silence for him.

His machines are runners in a Claude Code self-hosted environment, a public beta on Team and Enterprise plans. A runner is the process that executes sessions on your own hosts. The sample alert `ClaudeRunnerPollStale` fits: it fires at warning severity when a runner has not polled in over 60 seconds and the condition lasts 2 minutes. The runner's poll-age metric counts from the last successful poll.

```yaml
- alert: ClaudeRunnerPollStale
  expr: claude_code_self_hosted_runner_last_poll_age_seconds > 60
  for: 2m
  labels: {severity: warning}
  annotations:
    summary: "Runner {{ $labels.pod }} has not polled in >60s"
```

The threshold is a starting value that he can tune for his fleet size.